`lesson.json` is the common baseline of a lesson in the `k12-lesson-plan-creation` skill, part of Anthropic's GitHub repository anthropics/k12-teacher-skills. Claude writes it at Step 5a on every output path, before any document exists. The file fixes what the lesson package contains: the set of documents, every task, support, answer space, vocabulary item, look-for and teacher note, and the exact wording of anything that appears in more than one document. Because of this, the lesson plan, the student materials and the observation template cannot disagree, whichever way they are made.